**Full URL for Create a Memory on Google Cloud (Anthropic managed)**

*Exact URL for creating a memory via Google Cloud, Anthropic managed?*

Send a POST to this address:

```
https://claude.googleapis.com/v1/projects/$ANTHROPIC_GOOGLE_CLOUD_PROJECT/locations/global/workspaces/$ANTHROPIC_GOOGLE_CLOUD_WORKSPACE_ID/invoke/v1/memory_stores/$MEMORY_STORE_ID/memories
```

Three variables need values. `$ANTHROPIC_GOOGLE_CLOUD_PROJECT` is your Google Cloud project, `$ANTHROPIC_GOOGLE_CLOUD_WORKSPACE_ID` is the workspace ID, and `$MEMORY_STORE_ID` identifies the memory store that will hold the new memory (store IDs look like `memstore_...`). This is the Google Cloud form of the Claude API's Create a Memory endpoint, which adds a text document at a path inside a store. It is a beta API, called with `anthropic-beta: agent-memory-2026-07-22`.